CodeControl is one of the two skill groups in the LaunchDarkly plugin for Claude, and it deals with feature flags. Using these skills, Claude creates flags that follow the patterns already present in the codebase and wraps new code in them. Claude also manages targeting, rules, and progressive rollouts in each environment. A sample request from the plugin's listing is "Create a flag for the new checkout flow and wrap the code in it."